To get a spoken prompt to Claude from a phone, two icons matter. The microphone icon, found on the right side of the chat input field in a new chat, is tapped before speaking, and the arrow icon is tapped afterward to send what was said. These steps make up dictation, the speech-to-text input in Claude for iOS and Claude for Android.